How do you shut off a worker key that a restore brought back to life in self-hosted Claude Managed Agents? Collect the environment IDs with `ant beta:environments list`, then run `./cma-server-admin list-keys` with `-env <ID>` and `-all` once per environment to see its keys. A key ID starts with `etok_`. For every key that was revoked after the backup, supply that ID as `-key-id` to the `revoke-key` subcommand, working from the top directory of the old release's archive:

```bash
echo "$ANTHROPIC_API_KEY" | ./cma-server-admin revoke-key \
  -base-url http://127.0.0.1:8400 -env env_01595EKxaaTTGwwY3kyXdtbs \
  -key-id etok_01AbCdEfGhIjKlMnOpQrStUv -key-file -
```